**Q: A newer version of the Claude model I already use came out. My setup works fine, so is there any reason to revisit it?**

It's worth a few minutes. Each new Claude model brings its own strengths, and a newer version of your current model counts. Retry the more ambitious tasks that may have hit a ceiling before. Then run your go-to tasks across models and compare what comes back. Check in particular whether the more capable model gives you the same results at a lower effort level, the setting that signals how hard the model works. Effort affects how many tokens a task uses, so lowering it might make those tasks cheaper.